Testing a hotel concierge bot, a developer sent one request with the long guest handbook marked for reuse, left for lunch, and sent a second request forty minutes later. Nothing in the text had changed, yet `response.usage.cache_read_input_tokens`, the tokens served from cache, showed zero.

The entry had simply run out. In Claude API prompt caching, a content block marked `"cache_control": {"type": "ephemeral"}` has a default TTL (time-to-live, how long the entry lasts) of 5 minutes. Her Python request named no TTL, so the default applied:

```python
response = client.messages.create(
    model="claude-opus-5-6",
    max_tokens=16000,
    system=[{
        "type": "text",
        "text": guest_handbook,
        "cache_control": {"type": "ephemeral"}  # 5 minutes by default
    }],
    messages=[{"role": "user", "content": "When is breakfast served?"}]
)
```

A fair test repeats the identical prefix within those 5 minutes. For longer gaps, `{"type": "ephemeral", "ttl": "1h"}` on the block sets a 1-hour TTL.